**Q: Does the Claude SDK automatically resend when structured output fails schema enforcement, or is that on me?**

That's on you. The SDK doesn't retry a request that stops with `schema_enforcement_failed`, the stop reason that Claude models later than Claude 5.5 can return when a response doesn't match your schema.

A retry is still worthwhile, since the request is valid and can succeed on another attempt. Detect the stop reason, discard the response without running its tool calls, and send the request again from your own code. Keep in mind that server tools might have run already and can run again. If the retry fails too, check that your prompt and schema ask for the same keys and values.